**Estimating cost for a line-per-song playlist audit**

A radio station's agent checks music licenses and returns one line per song, minutes after the call started. Farid's cost spreadsheet counts only the text that his own code sends.

With async tools in the Claude API, that estimate runs low. The API adds short text to running results (first results with `"status": "running"`) and to late results (outcomes sent afterward), and this text counts toward input tokens. In a late result, it adds one or two tokens for each line of output, so a 400-song audit gains 400 to 800 tokens from its lines alone.

A second addition belongs in a different column. With the wait tool in `tools`, the API might add a short paragraph to the system prompt. That paragraph doesn't count toward input tokens, but it uses some of the context window.